Amara, a cloud administrator at a university lab, has prepared an AWS role for the lab's GitHub workflows. A researcher has written the step that calls Claude through Amazon Bedrock and asks her how the job should sign in to AWS.

Bedrock requires OIDC authentication when used with the Claude Code Base Action, the GitHub Action that runs Claude Code in a workflow. Its README handles this with a step placed before the Claude step:

```yaml
- name: Configure AWS Credentials (OIDC)
  uses: aws-actions/configure-aws-credentials@v4
  with:
    role-to-assume: ${{ secrets.AWS_ROLE_TO_ASSUME }}
    aws-region: us-west-2
```

The `role-to-assume` input reads the role from a GitHub secret named `AWS_ROLE_TO_ASSUME`, so Amara stores her role there. The `aws-region` input names the region, which is `us-west-2` in the example. After this step comes the `anthropics/claude-code-base-action@beta` step with `use_bedrock: "true"`.